"ROI and precision" is the guiding principle for enterprise proposals, which Tribe AI's Brand Voice plugin pairs with High formality, Medium energy and High technical depth. "Hook fast, earn attention" guides cold outreach, where formality is Medium, energy is High and technical depth is Low. Both rows come from the Tone-by-Context Matrix, the table of tone settings in the plugin's brand-voice-enforcement skill.